**From "Connection error" to a specific cause**

A failed API connection in Claude Code once produced only the generic message "Connection error". As of February 6, 2026, the message named the actual cause, with ECONNREFUSED and SSL errors given as examples. Invalid managed settings likewise started producing visible errors on that date. The version that introduced both diagnostics was Claude Code 2.1.33.